A man who runs a two-truck moving company calls his job list "the board" and his quotes "numbers." He asks Claude to turn his Monday routine into something reusable, and he has no patience for documents full of terms like "pipeline" or "deliverables" that he never uses.

In Anthropic's Small Business plugin, the build-agent skill writes such routines as new skills, and it directs Claude not to use generic business language. The rule is short: "Their words, or they won't trust it." If an owner says "the carrier file," the skill says carrier file; for the mover, it says the board and numbers. The reasoning is that a skill full of unfamiliar vocabulary is one the owner will not trust to run unattended, so Claude carries his terms into the `SKILL.md` it writes for him.